Marguerite administers Claude for a university's advancement office, while the app that her colleagues want linked is managed by someone in another department. She would like staff connected without individual sign-ins and wonders whether she can finish the job by herself in an afternoon.

Setting up Claude auto-connect needs an admin on both sides: one in Claude and one in the connected app. Auto-connect is the feature, generally available on eligible Team and Enterprise plans, that connects members with an email-matched account to a supported app the first time they use it. Because Marguerite holds admin rights only in Claude, she has to bring in the colleague who administers the app.

That colleague's part may be short. On some connectors, express admin setup takes one approval on the connected app's screen. Express setup applies to some connectors only, so she cannot assume that it covers hers.